Grace administers Claude for an organization that has the unified HIPAA configuration applied. A developer tells her that his weekly job needs to reach one more web address, and he forwards instructions from a friend at another company.

The job is a Claude Code cloud scheduled task, a research preview feature that runs a saved prompt automatically inside a cloud environment. Normally, the **Default** environment reaches a default allowlist of hosts, and extra domains go into **Allowed domains** in the **Edit cloud environment** dialog. With the unified HIPAA configuration applied, neither the default allowlist nor those steps apply, so the forwarded instructions are the wrong ones for Grace's organization.

Grace instead follows the separate procedure called "Network access with the unified HIPAA configuration". A run that starts a new session uses the change made there.